**Order of steps when swapping out an agent that has deployments**

Move first, destroy second. That order matters when a Claude Managed Agents deployment needs to outlast the agent it belongs to. An agent takes its deployments with it when the Anthropic Terraform provider destroys it, and the archiving is permanent. So point the deployment at a new agent, and only afterward run `terraform destroy` on the old `anthropic_beta_agent`, which is a beta resource type. Where a resource has deletion protection turned on, expect the command to error out rather than archive anything for that resource.